Dmitri is the secretary of a housing cooperative's board, and he is writing a one-page handout for the other members about the note-taking service they plan to link to Claude. He wants to list, by exact name, everything in it that deals with meetings themselves.

The Meeting.ai connector in the Claude marketplace has ten tools for meetings, and all of them start with the prefix `meetings_`:

```
meetings_create
meetings_export
meetings_notes
meetings_search
meetings_share
meetings_stop
meetings_tag
meetings_transcript
meetings_transcript_search
meetings_update_notes
```

Some names are close enough to confuse when copied. `meetings_search` and `meetings_transcript_search` are separate tools, as are `meetings_notes` and `meetings_update_notes`, and `meetings_transcript` is distinct from `meetings_transcript_search`. Dmitri's handout should keep all ten. These are the largest group among the connector's 17 tools.